Track Changes may stay on in a document when the Claude for Word pane closes before a batch of suggestions is wrapped up, or when Word fails to switch it off. On the next opening with write access, the add-in turns it off only when three conditions all hold: same browser profile, same document path or URL, and under 10 minutes since the batch began. Regardless of those conditions, that opening clears the leftover marker the add-in had written into the document, `claude.trackingSwitchedOn`.